Two certificate authorities (CAs) are the most that a Claude Enterprise MCP tunnel can hold, and that limit sets the order of work after setup refuses a CA that you supplied. Read the end of the setup message to learn which requirement went unmet. When only a new CA can satisfy it and the refused CA isn't used by any install, an Owner revokes the refused one first, and the new one is added second. The message that starts this process is `the CA that you supply is not usable`. Research preview tunnels follow it only from release 3.0.0 onward.